A ski-resort booking agent on Claude Sonnet 5.5 runs on Amazon Bedrock, with staging and production in separate AWS accounts. The developer copies a conversation between them and asks whether both count as the same owner of its reasoning.

Under preserved thinking, Sonnet 5.5's thinking blocks (resent reasoning) work only in the account that produced them or a linked one. Elsewhere the API drops them, unbilled, without failing the request. What "account" means depends on the platform:

- **Amazon Bedrock:** the AWS account.
- **Claude Models on Google Cloud (Google managed):** the Google Cloud project.
- **Claude API, Claude Platform on AWS, Claude Models on Google Cloud (Anthropic managed), and Microsoft Foundry:** the organization.

On Bedrock, then, staging and production are two accounts, and the blocks are dropped unless the accounts are linked. Claude Platform on AWS uses the organization instead.